**Who does what when Claude uses a client tool**

Client tool use in the Claude Messages API splits the work between the model and your application. A client tool is one that your own code executes: a model such as Claude Sonnet 5.6 decides to call it and supplies the arguments, and your application runs it.

Your part begins with the definition, sent in the request's top-level `tools` parameter. It has three pieces. The `name` must match `^[a-zA-Z0-9_-]{1,128}$`. The `description` is plain text about what the tool does, when it should be used and how it behaves. The `input_schema` is a JSON Schema object that lays out the expected parameters.

```json
{
  "name": "get_weather",
  "description": "Get the current weather in a given location",
  "input_schema": {
    "type": "object",
    "properties": {
      "location": {
        "type": "string",
        "description": "The city and state, e.g. San Francisco, CA"
      },
      "unit": {
        "type": "string",
        "enum": ["celsius", "fahrenheit"],
        "description": "The unit of temperature, either 'celsius' or 'fahrenheit'"
      }
    },
    "required": ["location"]
  }
}
```

Here only `location` is mandatory, `unit` is confined to two strings, and both properties carry their own description.

The model's part is the request to run the tool. The response then has a `stop_reason` of `tool_use` and holds at least one block of this shape:

```json
{
  "type": "tool_use",
  "id": "toolu_01A09q90qw90lq917835lq9",
  "name": "get_weather",
  "input": { "location": "San Francisco, CA" }
}
```

The `id` is unique to this block, `name` tells you which tool is wanted, and `input` is the object of arguments.

Control now returns to you. Pull those three values out of the block, find the tool in your code base that goes by that name, run it, and carry the conversation forward in a new request.